Adding a new sales rep, updating an existing one, granting a rep access to the Rep Portal, assigning a customer or a company to a rep, and setting up a commission program are all tasks in Velocity, the Shopify app for B2B brands with sales reps. In Claude, the plugin listed for carrying out these tasks is Velocity for Shopify.